Indentation shows where each call belongs in a streaming tool loop written with Claude's Python SDK. Event handling sits deepest, inside both loops. One level out, after a turn's events are consumed, the code asks the stream for the accumulated message with `get_final_message()`. At the top level, when iteration over turns has finished, comes `runner.until_done()`. All of this runs on the tool runner, a beta helper that executes tools such as `calculate_sum` for Claude.

```python
runner = client.beta.messages.tool_runner(
    model="claude-opus-5-6",
    max_tokens=1024,
    tools=[calculate_sum],
    messages=[{"role": "user", "content": "What is 15 + 27?"}],
    stream=True,
)
for message_stream in runner:
    for event in message_stream:
        print(event)
    print(message_stream.get_final_message())
print(runner.until_done())
```